**Design note: what our provisioning tool keeps after creating a federation issuer**

*Context.* The tool calls the Claude API's Create Federation Issuer endpoint (`POST /v1/organizations/federation_issuers`) with an `org:admin` OAuth access token, since Admin API keys are not accepted. A federation issuer is an OIDC provider trusted for workload identity federation. Our first one is GitHub Actions, registered under the slug `github-actions` with `https://token.actions.githubusercontent.com` as its `issuer_url`.

*Decision 1: store the whole 200 response.* Its fields are `archived_at`, `archived_by_actor_id`, `check_jti`, `created_at`, `created_by_actor_id`, `id`, `issuer_url`, `jwks`, `jwks_polling_disabled_at`, `max_jwt_lifetime_seconds`, `name`, `poll_status`, `type`, `updated_at` and `updated_by_actor_id`. Keeping all of them records the settings in effect, including those we left at their defaults.

*Decision 2: model the nested objects explicitly.* Key-polling health lives in `poll_status`, whose members are `consecutive_failures` (fetch failures since the last success), `last_fetched_at` (the last successful fetch) and `next_poll_at` (null if polling is paused). The whole object is nullable. For an issuer that uses OIDC discovery, `jwks` has `type: "discovery"` along with `ca_cert_pem` and `discovery_base`. The `explicit_url` and `inline` modes have different shapes, so parsing branches on `type`.

*Decision 3: include a fallback error path.* One branch handles `sandbox_egress_restricted`, the endpoint's own error, returned with status 403 and read from `error.details.error_code`. A second branch handles everything else, because any Claude API method, this one included, can return the general HTTP errors.